# Which corporate-legal command fits the task?

The corporate-legal plugin in Anthropic's claude-for-legal repository presents six commands at the end of its setup interview, the cold-start-interview skill. The choice depends on the work in front of you.

| If you need to | Run | What it does |
|---|---|---|
| Review a VDR (virtual data room) folder | `/corporate-legal:diligence-issue-extraction` | Returns findings categorized by your house materiality thresholds |
| Turn diligence findings into a schedule | `/corporate-legal:material-contract-schedule` | Builds the disclosure schedule in the purchase agreement's format |
| Prepare a board or committee written consent | `/corporate-legal:written-consent` | Searches your consents repository for precedent, then drafts in house format |
| Check subsidiary filings | `/corporate-legal:entity-compliance` | Shows filings due in the next 30, 60 or 90 days |
| See what remains before closing | `/corporate-legal:closing-checklist` | Lists conditions, documents, consents and filings, with the critical path |
| Manage a just-closed deal | `/corporate-legal:integration-management` | Provides a phased workplan, consent tracking and contract assignment at scale |

**If a deal is active and you are unsure where to begin,** the interview suggests `/corporate-legal:closing-checklist`, because it shows immediately where the plugin fits in your workflow.

**If you pick entity compliance,** its calendar is initialized from the entity list gathered during the interview, and it surfaces annual-report and registered-agent deadlines.

**If you pick diligence extraction or a written consent,** connect a research tool before the first run. The interview warns that every citation is flagged as unverified when no such tool is connected, whereas a connected tool lets citations be verified against a current database. In Cowork the connection is made at Settings → Connectors. In Claude Code you authorize the tool when a skill prompts you.